"How three YC startups built their companies with Claude Code," published by Anthropic on November 17, 2025, profiles HumanLayer, Ambral and Vulcan Technologies. It concludes that three traditional barriers to building software, namely technical expertise, team size and development time, are giving way to three new competitive advantages: clear thinking, structured problem decomposition, and the ability to collaborate effectively with AI.